**Preparing a Linux server for an agent with confined commands**

Mei administers the Linux build servers at a small game studio. A colleague hands her a TypeScript agent that worked on his own laptop with its shell commands confined, and asks her to get a fresh, minimal server ready to run it the same way.

The agent uses the sandbox of the TypeScript Agent SDK (`@anthropic-ai/claude-agent-sdk`), which is switched on with `sandbox: { enabled: true }` in the options of `query()`. That sandbox depends on platform support, and on Linux it also needs tools like `bubblewrap` and `socat`. Mei should make sure those tools are present on the server before the agent runs. If the enabled sandbox fails its startup check, the default `failIfUnavailable: true` stops the session, and `query()` reports a `result` message with `subtype` `"error_during_execution"` and the reason in `errors`.